`Program.cs` is the file that holds a minimal Claude API program written with the Anthropic C# SDK. Its body is plain: `using` statements come first, and top-level statements (executable code written directly in the file, outside any type declaration) follow them.

```csharp
using System;
using Anthropic;
using Anthropic.Models.Messages;

AnthropicClient client = new();

var message = await client.Messages.Create(new MessageCreateParams
{
    Model = "claude-opus-5-6",
    MaxTokens = 1024,
    Messages = [ new UserMessageParam { Content = "Hello, Claude" } ],
});

Console.WriteLine(message);
```